**Q: In Anthropic's control, track, prove framework, is "prove" just another word for showing the spend on a dashboard?**

No, visualizing spend belongs to the track lever. In Anthropic's framework for Claude Code on Google Cloud, each of the three levers has its own job. Control governs and apportions usage and costs. Track lets you see where the spend goes. Prove maps that usage to return on investment (ROI).

For the prove lever, Anthropic says the Claude Code metrics that platform engineers care most about measuring fall within three dimensions: usage, developer satisfaction and impact.